An office assistant built on the Claude API fetches its tool list on every request. The calendar's MCP server is slow to connect, so its tools show up on the second or third turn, and the model's earlier reasoning fails to verify right then.

Preserved thinking depends on a prefix check: a replayed `thinking` block must be preceded by an unchanged conversation, and `tools` counts. Adding or removing a tool after the first request produces the break `tool_set_changed`, kind `tools_changed`. The `prefix_diff.py` diff script shows it as `tools: X added` or `removed`.

Late-connecting plugins or MCP servers, disconnected providers, and changed permissions are typical triggers. In the code, look for `tools` mutated after session start or a listing fetched per request. The simplest remedy is to declare the full tool set at the start of the conversation and send that same set on each later request.